A junior developer has no administrator rights, so a colleague from IT types an admin password into the prompt during setup. He asks whose tool folders the sandbox will be able to read afterwards.

They are his own. In Anthropic Sandbox Runtime (srt) on Windows (alpha), read access to the profile's tool directories is a grant kept on disk. `windows-install`, or `installWindowsSandbox()` / `installWindowsSandboxAsync()` in code, applies it right after the elevated step, without elevation. The grant is made by, and for, the user whose process called the install, even when another administrator account answered the elevation prompt.

The result reports the outcome in `profileGrant`:

```typescript
const r = await installWindowsSandboxAsync({ srtWin })
// r.profileGrant: { applied: true, userSid, result } | { applied: false, reason }
```